When should a legal summarization project move to a smaller Claude model? The trigger is cost, driven either by how long the documents are or by how many of them need processing. If spending becomes a concern for either reason, Claude Haiku 5.5 is an example of a smaller model to try. Absent that pressure, the need for accuracy in legal work decides the matter, and Anthropic's advice is to begin with Claude Opus 5.6.